**Q: If my prompt tells the model to call the advisor, that's as good as forcing it, right?**

No. In the Messages API's advisor tool (beta), prompting is the substitute for cases where `tool_choice` can't force the call, and it carries no guarantee. The executor, which is the model doing the task, may still skip the advisor, so measure how often it really calls.

The method depends on the executor. Opus executors have dedicated prompting guidance, "Increasing advisor calls on Opus executors", and shouldn't be nudged. Other executors use the mid-conversation nudge: a short reminder sent as an extra user message when no advisor call has happened yet. To get your rate, count responses containing a `server_tool_use` block named `advisor`.